**Q: Can I tell how fresh a page is when Claude's web search tool returns it? And what else comes with each result?**

Check `page_age`, which says when the site was last updated. In a Claude Messages API response, each `web_search_result` item carries four fields besides `type`:

```json
{
  "type": "web_search_result",
  "url": "https://en.wikipedia.org/wiki/Claude_Shannon",
  "title": "Claude Shannon - Wikipedia",
  "encrypted_content": "EqgfCioIARgBIiQ3YTAwMjY1Mi1mZjM5LTQ1NGUtODgxNC1kNjNjNTk1ZWI3Y...",
  "page_age": "April 30, 2025"
}
```

`url` and `title` identify the source page. `encrypted_content` is encrypted content that you must pass back in multi-turn conversations, and a request that omits or alters it fails with a 400 validation error. These items form the `content` list of the `web_search_tool_result` block.